Ruby and PHP projects each install two packages to use Claude Models on Google Cloud (Anthropic managed). The Ruby pair is `anthropic` and `googleauth`, and the PHP pair is `anthropic-ai/sdk` and `google/auth`:

```bash
gem install anthropic googleauth
composer require anthropic-ai/sdk google/auth
```

Both languages' clients are in beta. Ruby code then constructs one with `Anthropic::GoogleCloudClient.new`, while PHP code declares `use Anthropic\GoogleCloud\Client;` and calls `new Client()`.